**Zoom plugin gotchas: early 429s and mismatched limits**

The "Common Gotchas" table in the Zoom plugin's rate-limiting guide, kept in Anthropic's knowledge-work-plugins repository, explains two puzzling symptoms. A 429 (Too Many Requests) on the first Zoom API request of the day means another app on the same account used the quota, because Zoom rate limits are per-account and shared by all apps. When the limits observed differ from the documented ones, the advice is to check the account type: Free, Pro or Business+.